A managed-services engineer is moving a client's fleet from the standard Claude Desktop on third-party (3P) package to the offline package of the same version. Most machines look routine, but three still run Windows 10, and on a shared host one user's profile returns "access denied" when he tries to open it.

Neither group should have the standard package removed. If a device's Windows build is below 22000, which covers Windows 10, the engineer leaves the package in place and contacts the Anthropic representative. The same applies whenever he cannot look inside a user's profile, whether because the profile container isn't attached or because access is denied. The look inside every profile is a required first step: it shows whether 3P data sits in `Claude_pzs8sxrjxfjjc`, a folder that Windows can delete once the package is gone.